**One company, very different needs**

Priya runs IT for a logistics firm on a Claude Enterprise plan. The warehouse planners, the developers and the finance staff all have identical access, and whenever the finance lead needs something done in billing, Priya does it for her.

Role-based permissions on Claude Enterprise plans address both problems. They let an organization decide which features and which connectors a particular team or group of members may use, so developers and planners no longer need the same setup. They also let the organization hand out individual pieces of admin access, such as billing or user management.

Priya first works out which teams need each capability and defines custom roles from that list. She can then build a role with Billing access for the finance lead without making her an Owner.